Standard pricing covers long-context requests on the Claude API for every model but one. The exception is Claude Haiku 5.5, where a prompt costs more once it is over 100,000 tokens. On the other Claude models, a prompt of that length or longer is billed at the standard rates.